**Getting from a long document to the passages that answer a question**

To find which passages of a document relate to a user's question, a program first prepares the document and then handles the question. Preparation means splitting the text into chunks by section, turning each chunk into an embedding (a numerical vector representing its meaning), and saving those embeddings in a vector database. Handling the question means embedding it too and searching the database for the most relevant chunks. These five stages form the basic retrieval-augmented generation (RAG) flow that Claude Academy's course "Claude with Google Cloud's Vertex AI" builds in Python.